**I figured I'd have to paste source files into messages for Claude Managed Agents to work on my GitHub project. True?**

No, pasting isn't needed, because GitHub access brings the repository to the agent. The feature has two parts. For code, repositories are mounted in the session's sandbox, the environment where the agent's tools run. For pull requests, the session uses the GitHub MCP server.

The split tells you which part a task relies on. Reading and changing files depends on the mounted repository, while pull request work goes through the GitHub MCP server. A task such as fixing a bug and then handling its pull request uses both.